Keyword filters decide where messages go at a city parking app: anything containing "refund" lands with finance, and anything containing "crash" lands with engineering. A driver who writes "the gate crashed down on my car and I want a refund" breaks both rules. The developer wants something that reads the message and works out what the person needs.

This task is ticket routing, and Claude can do it through the Claude API. Claude classifies each customer support ticket by intent (what the customer wants), by urgency and by other criteria, and those labels drive the routing. The work follows a sequence. The developer first writes a classification prompt and deploys it. After that comes evaluation of how well the tickets are being routed, followed by improvements based on what the evaluation shows.